Changing only the model in a Claude Haiku 4.5 integration may not be enough to run it on Claude Haiku 5.5. The Claude API rejects the request with HTTP 400 if it still sets a fixed thinking budget, overrides sampling defaults, or finishes with a partly written assistant message. For the last case, known as prefill, close `messages` on a user turn and rely on structured outputs. Delete the sampling parameters. Swap `budget_tokens` for `thinking: {type: "adaptive"}` together with `output_config.effort`.